**New to the Anthropic Java SDK here. What can I actually do with the things attached to a Claude Managed Agents session once it's up, and which imports do I need?**

Those attachments are called resources, and `client.beta().sessions().resources()` manages them on an existing session with three methods: `add` attaches a resource, `list` enumerates them, and `delete` detaches one. The params classes for adding and deleting share a package:

```java
import com.anthropic.models.beta.sessions.resources.ResourceAddParams;
import com.anthropic.models.beta.sessions.resources.ResourceDeleteParams;

var listed = client.beta().sessions().resources().list(session.id());
```

`add` takes the session ID plus a `ResourceAddParams`, and `list` can be called with just the session ID. `delete` is shaped differently: the resource's ID is the first argument, and the session ID goes inside `ResourceDeleteParams`. The whole group lives under the SDK's beta namespace.